Google Drive, as listed in the Claude marketplace, gives Claude access in two directions. On the reading side, the listing says Claude can read and analyze the content of four kinds of file: Google Docs, Sheets, Slides and PDFs. On the writing side, Claude can upload files directly to the user's Drive. Both abilities depend on Google Drive being connected to Claude.